**Hiding the "Cooked for…" line in Claude Code**

*Question:* How do I get rid of "Cooked for 1m 6s · done 6:05 PM" after every reply?

*Answer:* That line is Claude Code's turn duration message, controlled by `showTurnDuration`. It's a Boolean that defaults to `true`, so the message appears after each response until you switch it off. It's listed in `/config` as **Show turn duration**, or you can set it in any settings file (user, project, local, or managed):

```json
{
  "showTurnDuration": false
}
```

One fallback to know about: if an older version of Claude Code left a value for it in `~/.claude.json`, that value applies whenever no settings file sets the key.